Priya has just taken over administration of her company's Anthropic organization, and the only record of how teams are divided up is a spreadsheet that someone stopped updating months ago. She wants a current inventory pulled from Anthropic itself.

The Claude API has an endpoint for this: List Workspaces, called as `GET /v1/organizations/workspaces`. It returns the organization's Workspaces as a paginated list, meaning the results arrive in pages rather than in one unlimited response. The Workspace objects come back in a `data` array.

```bash
curl https://api.anthropic.com/v1/organizations/workspaces \
    -H 'anthropic-version: 2026-10-21' \
    -H "Authorization: Bearer $ANTHROPIC_API_KEY"
```

Priya should know two defaults before trusting the first result. Archived Workspaces and the organization's default Workspace are both left out unless she sets `include_archived` or `include_default` to true.